Claude Haiku is the model family to choose when speed matters most. Two typical cases are real-time user interactions and high-volume processing, where the fastest possible responses are needed. Haiku is Claude's fastest family and is optimized for speed and cost efficiency rather than maximum intelligence, so complex tasks that require strong reasoning are better matched to Claude Opus.